An academic support tutor at a law school is deciding whether to mention a study tool to the students she coaches, and she wants to know what steps it follows before it says anything about an upcoming final. The tool is the exam-forecast skill in Anthropic's claude-for-legal law-student plugin.

Its workflow runs in order. First, it takes in the past exams and confirms the sample size. Second, it analyzes each exam for format, subject coverage, question style, fact-pattern density and recurring traps. Third, it runs a cross-exam analysis of what is stable and what varies. Finally, it combines those patterns with the current syllabus into a forecast covering subject weights, format, professor hobby horses (topics the professor keeps testing) and study emphasis. The forecast is framed as a weighting heuristic for review time, not a prediction.